**Pre-mortem: three ways a loop guard for a Claude agent could fail**

Imagine a ticket-triage agent on the Claude API that sometimes keeps calling tools without concluding. Because looping is the risk, calls are the unit to limit. Two mechanisms count calls. A cap on calls per task is a *stop*: the application's code enforces it and the model never sees it. A last-call message is a *signal*: it tells the model, on the turn before the cap, that its next call is its last. The team lists the failures it expects before building either.

**Failure 1: only the cap ships.** The model has no view of the cap, so it cannot pace its work toward it. When the count is reached, the task is cut off and the ticket receives no answer. Prevention: send the last-call message ahead of the cap so that the model can reply.

**Failure 2: only the message ships.** Nothing enforces a signal. If a call stalls, the message does not hold and the task stays open. Prevention: keep an enforced stop in the code behind the message, since the two kinds of limit work best as a pair.

**Failure 3: the message is distrusted.** The harness, meaning the code that runs the loop, has to put the warning somewhere, and in a tool loop that tends to be near tool results. Some Claude models read harness text placed inside a tool result, or directly after one, as a possible prompt injection, an attempt to smuggle in instructions. Prevention: check the target model's migration guidance before adding the message. The same check applies to a task budget or a displayed clock.